Telling Team Chat users about Zoom meeting activity is handled by subscribing to meeting events through webhooks, an approach the Zoom plugin presents under "Advanced: Multi-Skill Integration" in its "AI-Powered Team Chat Bot with LLM Integration" use case. Each incoming request body is destructured, and only a `meeting.started` event leads to a notification. The closing `res.status(200).send()` sits outside that condition. The handler doing this work, published in the anthropics/knowledge-work-plugins GitHub repository, is registered with `app.post('/meeting-webhook', ...)` and opens like this:

```javascript
// Webhook handler for meeting events
app.post('/meeting-webhook', (req, res) => {
  const { event, payload } = req.body;
```